A young woman in India left school early and now finds that many jobs ask for a certificate she never earned. No trained subject teacher is available to her. Pratham's Second Chance program exists for women in her position: it helps young women who dropped out of school prepare for India's 10th-grade board exam, a credential required for many jobs, and it serves women without access to trained subject-matter instructors. The program's bottleneck was grading, not curriculum or motivation. Nishant Baghel, Director of Technology Innovations at Pratham and a visiting scientist at MIT Media Lab, described it in the Claude case study on Pratham: "These women didn't get a chance to practice the exam enough times because we didn't have enough people to grade all those answers."